Do the transcripts from a Claude app's eval run count as evidence that should sit in the repository? A yes is the only thing that justifies committing them. In that case the matching choice at the end of `/claude-api build-eval` is "Commit the eval and transcripts", which adds `.claude/hillclimb/<flow>/traces/` to everything in the recommended commit. The option is shown with its real size, quoted as "M files, ~Y MB", so the added weight is visible before the user picks it.